# Pairing session: who resends after a schema miss?

Two developers are looking at a Java service that asks Claude for JSON through structured outputs on the Claude API. The service uses a model later than Claude 5.5, and one log line reads `schema_enforcement_failed`, the stop reason that can mark a response that didn't match its schema.

**Mira:** I wanted an explanation in `stop_details`, and all I got was `Optional.empty()`.

**Tom:** That's expected. The value is `null` at this stop reason, which Ruby shows as `nil` and Python as `None`. When you stream, the stop reason itself comes in the `message_delta` event.

**Mira:** Did we send a bad request?

**Tom:** No. The request is valid, so another attempt can succeed. The SDK won't make that attempt, though. Our code has to send it.

**Mira:** Can I append the failed response to the history first?

**Tom:** Throw it away. It stays out of the conversation history, and none of its tool calls get run. Then resend, remembering that server tools might have run already and can run again.

**Mira:** Suppose the second attempt stops the same way.

**Tom:** Put the prompt beside the schema and check that both ask for the same keys and values.

**Mira:** And if they agree?

**Tom:** Log the request or hand it to a person, but don't drop it. More attempts might not help. The input may lack a value that the schema requires, or it may be a case that the schema can't express.

**Mira:** So the order is discard, resend, compare, escalate.

**Tom:** Yes. On a message thread, the resend goes in a new create request.